To have Claude work in a GitLab job on Amazon Bedrock with the tools `Bash`, `Read`, `Edit`, `Write` and `mcp__gitlab` allowed, the `acceptEdits` permission mode and `--debug` set, the example job runs:

```bash
/bin/gitlab-mcp-server || true
claude -p "Task: ${AI_FLOW_INPUT:-'Implement the requested changes and open an MR'}" --permission-mode acceptEdits --allowedTools "Bash Read Edit Write mcp__gitlab" --debug
```

When `AI_FLOW_INPUT` has no value, the fallback task is to implement the requested changes and open an MR (merge request). These two commands form the `script` of the Bedrock example in Claude Code GitLab CI/CD, currently in beta.